**Claude Code on the web in release 2.1.271**

Claude Code on the web changed its Routines page and its admin settings in the 2.1.271 release. The Routines page on claude.ai/code moved to a new layout with Yours and Templates tabs and two-column routine cards that show run status, and its calendar view was removed. In admin settings, the Cloud environments editor gained a Custom network access option. That option has the same allowed-domains list as the environment dialog on claude.ai/code.